Building and running a website or web app from Claude without setting up one's own servers is possible when someone else supplies the infrastructure. With the Macaly Cloud plugin, that provider is Macaly. Production hosting, the database and the cloud development environment all come from Macaly, according to the plugin's listing in the Claude marketplace.